Raúl put a path to a custom certificate file into his Claude Code settings, and it used to be picked up. In a session where the host application manages the model provider, the value now seems to do nothing.

Claude Code 2.1.300 changed sessions running with `CLAUDE_CODE_PROVIDER_MANAGED_BY_HOST`. They now ignore four kinds of variables found in settings: CA-bundle, tool-proxy, git TLS and git config variables. `SSL_CERT_FILE`, the variable Raúl set, is the example the changelog gives.

Under Claude Desktop the rule is narrower: these variables are ignored only in project settings. So Raúl should check two things, namely whether his session runs under Claude Desktop and, if it does, whether the variable sits in project settings.